# `betaresumption.WithResumes` and `ResumeIf`

`betaresumption.WithResumes` and `ResumeIf`, when either is set on the Anthropic Go SDK client, make a message thread (beta) resume turns that stopped early by itself, instead of waiting for a manual `Send` with no messages. Middleware runs again on every resume. For that reason the API rejects most body edits that change from one request to the next, such as a timestamp written into `System`.